To route Claude Code through your organization's LLM gateway (a proxy to the model provider) from a terminal, set the gateway's address and your credential using the real values from the gateway team. PowerShell users run these lines:

```powershell
$env:ANTHROPIC_BASE_URL = "https://llm-gateway.example.com"
$env:ANTHROPIC_AUTH_TOKEN = "sk-gateway-key"
```

The equivalent for Zsh and Bash is:

```bash
export ANTHROPIC_BASE_URL=https://llm-gateway.example.com
export ANTHROPIC_AUTH_TOKEN=sk-gateway-key
```

The address belongs in `ANTHROPIC_BASE_URL`. A bearer token belongs in `ANTHROPIC_AUTH_TOKEN`, while an API key goes in `ANTHROPIC_API_KEY` instead.